**Munis covered in the ICE Data Services plugin for Claude?**

Yes. The ICE Data Services plugin, listed in the Claude marketplace for analyzing U.S. fixed income trade and reference data, lets users query municipal bond trades. The muni trades it covers are those reported to MSRB RTRS. That reporting system differs from the one behind the plugin's other trade coverage: corporate, agency and securitized product trades are the ones reported to FINRA TRACE. The plugin thus draws on trades reported to two systems, with MSRB RTRS being the one that applies to municipal bonds.